Ingrid, a marine biologist, uses Claude Code to script downloads of ocean temperature data. One afternoon it stops before running a shell command and asks whether she wants to go ahead, because the call would send her account email address to the network. She wonders whether something is broken.

The question comes from a check added in Claude Code 2.1.317. It asks before a web or shell tool call sends the user's account email address to the network.

The same release covers a second surprise that Ingrid could meet when she sets the download up to run on a schedule. If a new cloud scheduled task created with `/schedule` gets connectors she did not ask for, `/schedule` now shows a warning that says how to remove them.